A backend developer keeps his SSH keys and cloud login on the same laptop where Claude Code runs tests. His company already blocks the agent from reading secret files, so he wonders whether those keys are covered too.

Anthropic's AI-native SDLC playbook (August 21, 2026) notes a gap. `permissions.deny` governs Claude's file tools, but a sandboxed shell command could still read `~/.ssh` or `~/.aws/credentials` by default. The `credentials` block inside `sandbox` closes it, as in this excerpt from the playbook's example managed settings:

```json
"credentials": {
  "files": [
    { "path": "~/.ssh", "mode": "deny" },
    { "path": "~/.aws/credentials", "mode": "deny" }
  ],
  "envVars": [ { "name": "GITHUB_TOKEN", "mode": "deny" } ]
}
```

The `files` entries deny those reads. The `envVars` entry strips the named secret, here `GITHUB_TOKEN`, from the environment of every sandboxed command.